Bio Research, a Claude plugin for life science researchers, can launch nf-core bioinformatics pipelines. The pipelines named in its marketplace listing cover three analyses: RNA-seq, variant calling and ATAC-seq. Input can come from either of two places, the researcher's local data or public GEO/SRA data. Launching these pipelines is one of the plugin's analysis workflows.